Rafael notices that the session working on his documentation site has built up a very long conversation. From another terminal he asks Claude to send it the text `/compact`, expecting the command to run there. The text shows up, and nothing else happens.

Claude Code's cross-session messaging carries text that one Claude writes to another of your sessions. A command inside that text, such as `/compact`, arrives as plain text, and Claude Code never executes it. To run the command, Rafael types it in the documentation session himself.

Ordinary requests have a limit too. If the message asks for an edit and the receiving Claude acts on it, Claude Code checks those tool calls against the receiving session's permission mode and rules, so the documentation session's own permissions still apply.